Running the `gh` CLI, launching a local eval script and querying Linear's GraphQL API are different jobs, yet an agent in Claude Managed Agents can reach all of them the same way. Whenever the work depends on credentials or binaries on the developer's host, the agent requests it and the process reading the session's event stream performs it. The mechanism is a custom tool handled host-side, with `agent.custom_tool_use` as the request and `user.custom_tool_result` as the reply.